A weekly commitment of 2-3 hours is part of the leadership rules for Model Context Protocol (MCP) groups, but it is stated for only one of the two leadership roles. Interest Group Facilitators are held to the requirements common to all group leaders, and this time figure is not among them. The hours are for Working Group activities, and the role that carries them is the Working Group Lead. The rule appears in SEP-2149 (created 2025-01-15, Final), preserved as a record of the accepted governance design.